**Where do I write down what our scores mean, and will the loop overwrite it?**

*A teammate keeps asking what "verbosity" measures in our `/claude-api hillclimb` report.*

Put the explanation in `metrics.md`, at the top of the working directory (by default `.claude/hillclimb/<flow>/`). It is a free-text markdown rubric describing what each metric means, and the full report viewer renders it.

The file that gets rewritten is the other prose file, `narrative.md`. That one is a model-authored executive summary of the eval hill-climbing run. It is rewritten after every round, and it receives a final version when the loop ends. Send your teammate to `metrics.md` for definitions and to `narrative.md` for the current account of the run.